**Research, Claude Code and Cowork in no-project rows**

claude.ai Research, Claude Code and Cowork can each contribute to rows with no project ID in a beta Usage and Cost Analytics API report grouped by project and project tag. For Research, part of each run's cost goes there, and the chat's own messages remain under the chat's project. For Claude Code and Cowork, it is some of the usage on a person's own computer for a project that they can't open: one that is deleted, outside the organization, or private to another person.